If Claude isn't following a project's instructions on your new computer, check whether you have accepted them yet. Projects brought into Claude Desktop from a zip export, the file Claude for Government users make on an old computer when their organization allows a move, show up under Projects. Accepting is the required step before Claude will act on imported project instructions.